A value set through the Claude Tag API can later read differently because a person edited it afterward in claude.ai or Slack: the more recent change is the one that holds. How much people can overwrite depends on Claude Tag read-only mode. If it's off, every setting and every Bundle attachment is open to replacement. If it's on, its rules refuse some edits, yet the edits they permit can still overwrite API values. The API is a beta for Claude Enterprise organizations only.